To submit a conclusion on messages that Anthropic flagged for an organization's review, a caller sends a request to `POST /v1/compliance/review/cases/{case_id}/respond`, the beta Respond to Review Case endpoint of the Claude API. The credential that can make this call is defined by its type and its scope. The type is an Admin API key, and the scope on that key is `write:compliance_review_cases`.